Claude Code v2.1.261 through v2.1.283 printed a less specific version of the Cloud gateway startup message, shown when administrator policy requires the Claude apps gateway sign-in. Rather than naming the configured credential, it listed the candidates:

```text
Administrator policy requires a Cloud gateway sign-in on this machine; the Anthropic-issued credential configured here (ANTHROPIC_API_KEY, ANTHROPIC_AUTH_TOKEN, or apiKeyHelper) is not used.
```

If you see that wording and can't tell which credential to remove, update to v2.1.284 or later and start `claude` again.